**Would a 25 MB request to Claude go through on every cloud platform?**

On all but one. Amazon Bedrock limits requests to 20 MB, so 25 MB is too large there. The other partner-operated platform, Claude Models on Google Cloud (Google managed), allows 30 MB. The three Anthropic-operated platforms, which are Claude Platform on AWS, Claude Models on Google Cloud (Anthropic managed), and Microsoft Foundry, support Messages and Token Counting requests of up to 32 MB. Every one of these limits is well under the 128 MB that the first-party Claude API accepts for Messages and Token Counting. Consult your platform's documentation for its current value.